Effort, the Claude Platform setting that trades cost for intelligence, decided how Claude Opus 5 compared with Claude Opus 4.8 in Anthropic's tests on 478 SWE-bench Pro coding problems. At default effort, Opus 5 solved 12 more points of tasks and cost 21% more per solved task. At `low`, it still outscored Opus 4.8's default while costing about 30% as much per solved task. The baseline is one Opus 4.8 run at shipped defaults, and costs were priced as a customer is billed.